A data engineer, Leila, has two things she wants an AI application to reach: a Git repository on her laptop and a weather API on the internet. She assumes they need two unrelated integration methods, since one is on her machine and the other is not.

Both fit the same role in the Model Context Protocol (MCP), version `2026-07-28`: the server. An MCP server provides specialized context and capabilities by exposing resources, tools and prompts, which are MCP primitives. A server can be a local process, such as one for files and Git or for a database, or a remote service, such as one for external APIs. Leila would build or run one local server for the repository and one remote server for the weather API. Each operates independently with a focused responsibility, and each must respect security constraints.